**I know my own field inside out but I've never been a programmer. I heard someone at Vercel thinks people like me can now contribute to the AI world through "skills." Did I hear that right?**

You did. Andrew Qu, Chief of Software at Vercel, made that point in a Q&A with Anthropic. His words were: "Skills have opened up the door for non-technical people with a background in a specific field to contribute to the AI ecosystem." Skills are packaged knowledge that an agent can use, in a format Anthropic published as an open spec. Qu built skills.sh, a registry where people discover and install them. The people he describes lack technical training but have a background in a particular field, and the example he gave was a marketer.